`output_format` has a narrower role in v1 of the Anthropic Python SDK. Helpers such as `client.messages.stream()` keep `output_format=Model` for passing a class that describes structured output. A schema written as a dict no longer goes there on any message method or helper; when migrating from `0.x`, move it to `output_config={"format": {...}}`.

```python
# Schema dict: before (0.x) and after (v1)
client.messages.create(..., output_format={...})
client.messages.create(..., output_config={"format": {...}})

# Class: unchanged on helpers
client.messages.stream(..., output_format=Order)
```